**Six per minute, two at once: the pace for tenant-wide usage reports**

A team that pulls usage and estimated cost for several Claude for Government organizations into its own tools has to pace its Analytics API calls. No more than two requests may run simultaneously, and no more than six may be sent in a minute. If two scripts each hold their own key, they share those six requests. These numbers are the rate limit for tenant usage keys, which are in beta.